**MCP tool search: default state and supported models**

Tool search is the Claude Code feature that defers MCP (Model Context Protocol) tool definitions and lets Claude discover them on demand. It is enabled by default. Claude Code uses it with Claude Opus 4, Claude Sonnet 4, Claude Haiku 4.5, and later models; on Google Cloud's Agent Platform the minimums are Opus 4.5, Sonnet 4.5, and Haiku 4.5. With earlier models, every MCP tool loads upfront, and setting the environment variable `ENABLE_TOOL_SEARCH=true` doesn't change that.